Tomás maintains a price-comparison script for a bicycle shop. It loops over the online search results that come back through the Claude API, and one morning it crashes because the thing it tried to loop over was not a list.

His code assumed a single shape, but the content of a web search tool result block can take two. The Claude API beta Messages reference defines `BetaWebSearchToolResultBlockContent` as either a `BetaWebSearchToolResultErrorObject`, which is an error object, or an array of `BetaWebSearchResultBlock` items, which are the individual results with `type: "web_search_result"`.

The repair is a check before the loop. When the content is an array, Tomás iterates over the results and reads each `title` and `url`. When it is a single object, he treats it as the error case and sends it to separate handling.